**Q: Before I add the dependency, how big is the API of `ClaudeForFoundationModels`? What do I actually have to learn?**

The public surface is compact. Claude for Foundation Models, a beta Swift package for the OS 27 betas, exposes its conformance as a provider for Apple's Foundation Models framework, plus four configuration types that reach it: `ClaudeLanguageModel`, `ClaudeModel`, `AuthMode` and `ClaudeServerTool`.

`ClaudeLanguageModel` is the entry point you hand to Apple's `LanguageModelSession`, and `ClaudeModel` values identify the model, such as `.sonnet5`. In this example you also set a credential and a server-side tool, which runs on Anthropic's infrastructure:

```swift
let model = ClaudeLanguageModel(
  name: .sonnet5,
  auth: .appAttest(clientID: "clid_..."),
  serverTools: [.webSearch(maxUses: 5)]
)
let session = LanguageModelSession(model: model)
```

From there you use the session as you would with any Foundation Models provider.